The Claude Enterprise security center can be opened by an organization's Owners and by its Primary Owner. It is a page in Organization settings, released in beta on November 5, 2026, that compares Claude's security settings for chat, Cowork, and Claude Code with Anthropic's configuration best practices. Owner and Primary Owner are the two roles Anthropic names as having access.